Amara is building an internal admin dashboard for a logistics firm. One button cancels an outstanding invitation to the firm's Anthropic organization, and she needs to define a data structure for whatever comes back. She had assumed a deletion would return an empty body.

The button calls Delete Invite in the Claude API (`DELETE /v1/organizations/invites/{invite_id}`), a beta organization endpoint that deletes a pending invite. It returns an object with three fields. `type` is the deleted object type and reads `"invite_deleted"`. `invite_id` is a string with the invite's ID. `id` is also a string holding the ID of the Invite, but it is deprecated in favor of `invite_id` and always has the same value.

```json
{
  "id": "invite_015gWxCN9Hfg2QhZwTK7Mdeu",
  "invite_id": "invite_015gWxCN9Hfg2QhZwTK7Mdeu",
  "type": "invite_deleted"
}
```

Amara models all three fields and reads the ID from `invite_id`.